**I'm curious how the MCP tunnel proxy learns its own domain. I see a `-tunnel-domain` flag mentioned in one place and a values key in another.**

Each belongs to one mode of the Anthropic Helm chart for MCP tunnels, a research preview feature of Claude Platform. If `setup.enabled` is true (programmatic access), the chart takes the domain from the Secret and injects it as the `-tunnel-domain` flag, so you write nothing. If `setup.enabled` is false (manual provisioning), the values key is required, and you fill it in with the domain displayed on the tunnel's detail page in the Claude Console:

```yaml
setup:
  enabled: false
gateway:
  config:
    tunnel_domain: YOUR_TUNNEL_DOMAIN_HERE
```

This is the same value you export as `TUNNEL_DOMAIN` when generating the server certificate.